A wedding photographer in São Paulo signed up weeks ago to try Claude Duet, the version of Claude that you message like a person and that works in your connected apps. She has heard nothing, and she wants to know whether she can count on having it before her busy season begins.

She can't plan around a particular day. Claude Duet is a research preview, and access opens in waves. Joining the waitlist doesn't guarantee a specific date. People are added gradually, and an email arrives when it's their turn. Features can also change during the research preview, so what a friend describes today may differ by the time she gets in. An invitation from a current Claude Duet user is the other route, provided she has a Pro, Max, or Ultra plan and an account in the US, India, Indonesia, Brazil, or Japan.